Domain verification by the parent organization is what makes the Compliance API Activity Feed record account-level activities, those that belong to a member's account, for members on an additional email domain. Recording begins when the domain is verified, with no backfill of earlier activity. Subdomains are handled separately, so verifying `example.com` leaves `eu.example.com` uncovered. For members on a domain that cannot be verified, such as `gmail.com`, the feed does not record these activities.